A freelance developer named Tomasz has an empty Node.js project and an afternoon to get a listener running for a client's video call notifications. He needs to know what to install, which route to create and which port to open.

The Express.js webhook server example in the Zoom plugin, part of Anthropic's knowledge-work-plugins repository, answers all three. Dependencies come from one command:

```bash
npm install express body-parser crypto
```

Zoom's events arrive as JSON, so the app parses bodies with `express.json()`. It accepts them at `POST /webhook` and listens on port 3000:

```javascript
const express = require('express');
const crypto = require('crypto');
const app = express();

app.use(express.json());

app.post('/webhook', (req, res) => {
  const { event, payload } = req.body;
  // validation, signature check and event handling go here
});

app.listen(3000, () => {
  console.log('Webhook server running on port 3000');
});
```

With the parser in place, the handler can read `event` and `payload` straight from `req.body`.